Because its digest page is written to Notion, the Field monitor agent template for Claude Managed Agents needs a Notion connection. It points at the endpoint `https://mcp.notion.com/mcp`, marks the connection as `type: url`, and labels it `notion`. These three values form a single entry under `mcp_servers` in the YAML frontmatter of the agent definition file `agent.md`.

```yaml
mcp_servers:
  - name: notion
    type: url
    url: https://mcp.notion.com/mcp
```